Every night at closing, a bike-rental chain runs one job per shop to summarize repairs. The job code rebuilds the assistant's full setup forty times, once per location, and nobody is sure that all forty copies still match.

The intended pattern in Claude Managed Agents, a beta feature, separates definition from use. The developer creates an agent one time. An agent is a reusable resource that holds the model, system prompt, tools, MCP servers and skills. The creation response includes an `id`, such as `agent_01HqR2k7vXbZ9mNpL3wYcT8f`, which the chain stores in its job settings. Each shop's nightly run then starts a session, in which Claude works under that configuration, and references the agent by that ID. Because agents are versioned, one shared definition is easier to manage across many sessions than forty rebuilt ones. Some agent-setup details differ on Amazon Bedrock.